**What's the shape of the `fallbacks` argument in the Anthropic Python SDK, and does it need a beta header?**

It does need one. A server-side refusal fallback, where the Claude API re-runs a policy-declined request on another model within the same call, goes through `client.beta.messages.create`. Pass a list of objects with a `model` key:

```python
import anthropic

client = anthropic.Anthropic()
response = client.beta.messages.create(
    model="claude-fable-5-2",
    max_tokens=16000,
    betas=["server-side-fallback-2026-07-01"],
    fallbacks=[{"model": "claude-opus-4-8"}],
    messages=[{"role": "user", "content": "Review this network script"}],
)
```

This array form also accepts `server-side-fallback-2026-06-01`; any other `server-side-fallback-*` value returns a 400. The Batches API rejects `fallbacks`. On Amazon Bedrock, Vertex AI and Microsoft Foundry, where it's unavailable, and on Claude Platform on AWS, where it isn't listed, use the client-side `BetaRefusalFallbackMiddleware`.